Showing that a particular business rule's test ran requires per-test results, and a raw log offers only counts. JUnit-style XML lists every test, which is why it is kept whenever the runner supports it:

```
pytest --junitxml=<file>
dotnet test --logger "junit;LogFilePath=<file>"
gotestsum --junitfile <file>
```

Maven writes its reports to `target/surefire-reports`, `jest-junit` is another listed option, and `dotnet test` may use `trx` instead. The raw output is captured with `tee` whether or not XML exists. These rules are set by `modernize-verify` in the code-modernization plugin for Claude Code.